**Bright Data plugin: Google search**

The Bright Data plugin for Claude Code gives the agent the ability to search Google. Results come back as structured JSON. Search is one of several areas that the plugin's skills cover, alongside web scraping, structured data feeds, a guided scraper builder and MCP tools. The plugin's Claude marketplace listing illustrates the feature with the prompt "Search Google for 'best hiking trails in Colorado'".